**The `resume` option**

`resume` is a Claude Agent SDK option that takes a session ID and returns the agent to that specific session. The agent carries on with full context from the point where the session left off. Python sets it with `ClaudeAgentOptions(resume=session_id, ...)`, and TypeScript with `options: { resume: sessionId, ... }`. The ID comes from the `session_id` field of an earlier run's result message.

```python
import asyncio
from claude_agent_sdk import query, ClaudeAgentOptions, ResultMessage

session_id = "..."  # captured from an earlier result message


async def main():
    async for message in query(
        prompt="Now implement the refactoring you suggested",
        options=ClaudeAgentOptions(
            resume=session_id,
            allowed_tools=["Read", "Edit", "Write", "Glob", "Grep"],
        ),
    ):
        if isinstance(message, ResultMessage) and message.subtype == "success":
            print(message.result)


asyncio.run(main())
```